An operator who halts an agent on one sandbox host should not assume it is halted everywhere. The same agent's sessions on cloud environments continue, a second host's dispatcher carries on as before, and the Claude Managed Agents API has nothing held, archived or revoked. Only that host's ledger and the sandboxes its OpenShell gateway lists fall within reach. These are the limits of `agentpolicy stop` in the openshell-policy reference in anthropics/claude-quickstarts.